**Q: I wrote `message.resource_links` on a `TaskNotificationMessage` in the Python Agent SDK and it doesn't work. I thought it was a normal field?**

It isn't one, because the `TaskNotificationMessage` dataclass defines no `resource_links` field. The value, a list of files that a backgrounded MCP tool call returned by reference, lives in the `data` dict that the message inherits from `SystemMessage`.

```python
links = message.data.get("resource_links")
if links:
    for link in links:
        print(link)
```

Use `.get()`, since the key is not always present. The Claude Code CLI adds it on `"completed"` notifications, and omits it when the result had no links or when the task wasn't an MCP tool call. It also requires Python Agent SDK 0.2.150 or later with Claude Code v2.1.257 or later.